**Code review: request body for creating a Claude API user profile**

A pull request builds this body for `POST /v1/user_profiles`, the call that registers an end customer of a platform:

```json
{
  "external_user_details": {
    "country": "us",
    "email_hash": "",
    "onboarded_at": "2025-03-04"
  },
  "metadata": {
    "plan": "team",
    "seats": 12,
    "referrer": ""
  }
}
```

**`country`.** The value has to be an ISO 3166-1 alpha-2 code in upper case, matching `^[A-Z]{2}$`, so write `US`. The API checks only that form, two uppercase ASCII letters. Confirm too that the code describes the customer's country and not our platform's.

**`email_hash`.** An empty string is too short, since the range is 1 to 255 characters. Either send the hash we compute or drop the field. The same range covers `name_hash`. Anthropic handles both as opaque strings and leaves the choice of hash function to the platform.

**`onboarded_at`.** A bare date is not enough. The field needs a complete RFC 3339 timestamp, at most 1 minute in the future. No `access_type` is sent here, so the profile is `application` and the value should be the end-user's sign-up time. On a `passthrough` profile it would be the time the company became our customer.

**`metadata`.** Every value must be a non-empty string, which rules out both `12` and `""`. The map allows 16 keys at most, keys up to 64 characters and values up to 512.

Corrected version:

```json
{
  "external_user_details": {
    "country": "US",
    "email_hash": "9f2c71ab44d0",
    "onboarded_at": "2025-03-04T17:22:05Z"
  },
  "metadata": { "plan": "team", "seats": "12" }
}
```

The `external_user_details` object is not accepted under the legacy `user-profiles-2026-03-24` and `user-profiles-2026-08-18` beta headers.